Executor-advisor and orchestrator-worker designs both involve one Claude model passing something to another, but the handed-off item differs. An executor passes along hard decisions, and an advisor receives them. An orchestrator passes along bulk work, and lower-cost workers receive it. The first handoff is an escalation prompted by difficulty, and the second is a delegation prompted by volume. These are the two common multimodel patterns on Claude Platform, each pairing a lower-cost model with a frontier model.